**How do we keep Claude Code out of build output and vendored code for the whole team? One wrinkle: two of us maintain the code generators and need to see generated files.**

Anthropic's article "How Claude Code works in large codebases" recommends `.ignore` files for excluding generated files, build artifacts and third-party code. It also recommends committing `permissions.deny` rules in `.claude/settings.json`. Committing them puts the exclusions under version control, so every developer gets the same noise reduction without configuring anything personally. Your wrinkle is covered as well. Anthropic recognizes that in some codebases the generated files are themselves the subject of development work, and developers who work on code generators can override the project-level exclusions in their local settings. The rest of the team is unaffected by that override.